PHP's `BetaRunnableTool` wraps a run closure around a tool schema that the developer writes by hand. It does not generate the schema. That places it among the cases where a Claude API tool needs the raw JSON format, meaning a `name`, a `description` and an `input_schema` written out explicitly. The other cases are the manual approach to tool use and any SDK that lacks support for the Tool Runner (beta), the feature that generates schemas from code in Python, TypeScript, Java, Go and Ruby.